A message on Linux saying that virtualization isn't available can appear even on capable hardware, because firmware sometimes has the feature disabled although most computers support it. The fix is to open the BIOS or UEFI settings, turn virtualization on, and restart. The capability in question is KVM hardware virtualization, which Claude Cowork in the Linux beta of Claude Desktop needs in order for Claude to run commands on your computer.